**Q: On a multi-tenant MCP server, should I guard the webhook subscription `id` like an API key? I assumed anyone holding it could unsubscribe us.**

The `id` does not grant that power. In SEP-3415, the Model Context Protocol (MCP) Events Extension (created 2026-10-05, status Final), the server-derived `id` is a routing handle and not a capability.

Protection against cross-tenant tampering, such as unsubscribing another tenant or rotating its secret, comes from authentication. Webhook mode requires an authenticated principal, and the subscription's identity is the tuple `(principal, delivery.url, name, arguments)`. Because `principal` is part of that identity, another tenant cannot reach your subscription by guessing the tuple.